Changing who a design is shared with calls for Claude on web or desktop, because the iOS and Android apps don't adjust sharing settings. Other work does happen on a phone: requesting a design in any conversation, coming back later to see what Claude produced, opening it full screen from the Artifacts tab and making edits. That is how Claude Design divides between the mobile Claude app and the web and desktop versions.